A developer who maintains her team's copy of a media-generation skill notices a newly released video model that suits their ads better than the current choice. She wants Claude's instructions to reflect it. The skill is the QuickDesign CLI skill, from the `quickdesign` plugin in the claude-plugins-community repository.

Its maintenance instruction has two parts. When a new model lands that fits better than the current default, she adds a card at `models/<slug>.md`, copying the format from any existing card, such as `models/kling-3-pro.md`. A card holds a model's gotchas and prompt skeleton. The second part is conditional: only if the newcomer becomes the new universal default does she also update cardinal rule #0, which currently names `seedance-2.0-r2v` as the default video model, and the decision tree that routes requests to documents.